**My chat app copies every old photo into the newest user message, since I assumed Claude only sees the latest turn's images. Is that needed?**

It isn't. In a multi-turn conversation on the Claude API, Claude has access to every image from earlier turns. New pictures go into later `user` turns as `image` content blocks, the same way as in the first turn, and the new turn's content doesn't need to repeat the earlier ones.

Suppose turn one held two images and a later turn adds two more. Asking "Are these similar to the first two?" works as is. Each request still resends the full conversation history, so the earlier images stay in their original turns. What you can drop is the duplicate copy in the newest message.